Jargon is ruled out when market commentary is written for retail clients, though more technical language is allowed for sophisticated investors. The commentary stays short: 2-3 sentences on the quarter's market events, an account of the effect on the portfolio, and 2-3 sentences on outlook and positioning rationale. Claude receives these instructions in Step 5 of client-report, a skill in Anthropic's anthropics/financial-services repository.